**I set `CLAUDE_CODE_ENHANCED_TELEMETRY_BETA=1`, so my `PreToolUse` hooks should be in the Agent SDK trace, right? I can't find them.**

That variable alone isn't enough for hooks. The Claude Agent SDK's `claude_code.hook` span wraps the hooks that run for one of the logged hook events, and `PreToolUse` is among them, but this span also requires detailed beta tracing. Set both `ENABLE_BETA_TRACING_DETAILED=1` and `BETA_TRACING_ENDPOINT` to get it.

Before you do, be aware that this pair has a side effect: it also changes where your logs and traces go. Once enabled, hook spans appear as children of the turn's `claude_code.interaction` span. All of this is beta, and span names and attributes may change between releases.